**The `anthropic-domain-verification-` TXT record**

The `anthropic-domain-verification-` prefix begins the value of the DNS TXT record used to verify a domain for Claude single sign-on (SSO). The setup screen displays the record, and the full Value should be copied with the copy button, since it is longer than what is visible in the box. In the DNS provider, add a TXT record with that string pasted exactly, because it is case-sensitive. Place it alongside existing TXT records without replacing them. The domain must match exactly what was entered during verification, including any subdomains.